The Claude Code Action repository (anthropics/claude-code-action on GitHub) offers contributors four development scripts, all run through Bun. `bun test` runs all tests. `bun run typecheck` type checks the code. The other two concern style: `bun run format` formats the code with Prettier, while `bun run format:check` checks the code's formatting.

```bash
bun test
bun run typecheck
bun run format
bun run format:check
```